A trade association sells passes to its annual online conference, and its developer, Tomás, is writing a tool that issues passes, corrects them, looks them up and cancels them through Zoom Events. He needs the granular OAuth scope, the per-endpoint permission string, for each action.

The Zoom plugin for Claude in Anthropic's knowledge-work-plugins repository answers this in its reference file `granular-scopes.md`. According to that file, the five Zoom Events Tickets endpoints use four scopes, each also listed with an `:admin` variant:

| Endpoint | Scope |
|---|---|
| Create tickets | `zoom_events:write:ticket` |
| Update ticket | `zoom_events:write:ticket` |
| Get a ticket | `zoom_events:read:ticket` |
| List tickets | `zoom_events:read:list_tickets` |
| Delete a ticket | `zoom_events:delete:ticket` |

Tomás should notice that updating a ticket is listed under the same `write` scope as creating one, and that fetching one ticket and listing tickets are listed under different `read` scopes.